Before committing engineering time, a partnerships manager at a real estate data company wants to know how big Claude's catalog of outside integrations is and whether many people use it. She needs figures she can attribute in a planning memo.

Anthropic gave two on June 8, 2026, in its announcement of observability for developers building connectors. It said that Claude's directory held over 300 third-party connectors, and that they were used by millions of people every day. Connectors are built on the Model Context Protocol (MCP). Both figures are Anthropic's own and describe the directory as of that date, so her memo should carry the date and the attribution. If her company goes ahead, the same announcement says that developers can now submit an MCP server to the directory directly in Claude.